**Q: Same tool, callable by Claude directly and from its code. Possible, or do I have to pick?**

It is possible with a single definition. Programmatic Tool Calling (PTC) in the Claude API lets Claude write code that calls tools in the code execution environment, and a tool's `allowed_callers` field can list more than one caller. According to the Claude Cookbook tutorial of November 24, 2025, which uses the beta messages API, including both callers allows both kinds of invocation. In Python:

```python
tool["allowed_callers"] = ["direct", "code_execution_20250825"]
```

Here `direct` stands for invocation by the model itself, and `code_execution_20250825` stands for invocation from code execution. Because this list includes the code execution caller, use it only on tools that are safe for programmatic or repeated execution.